**Design note: a provisioning script that feeds `ant` generated bodies**

Our script builds Claude API request bodies in Python and sends them with Anthropic's `ant` CLI to beta Managed Agents resources. Four rules govern it.

**Generation finishes before `ant` starts.** The CLI polls stdin once, for 10 ms at most, and abandons it if it is still empty. We therefore ban `cmd | ant ...` and `ant ... < <(cmd)` for generators.

**Exit success is not delivery.** A missed body usually surfaces as a `Required flag` error, but only when something required is lacking. When nothing required is lacking, `ant` silently sends a bodiless request. We cannot infer from a successful call that our fields were sent.

**Credentials avoid here-strings.** Vault credentials carry a secret in the required `auth` field of `ant beta:vaults:credentials create`. The shell may back a here-string with a temp file, so that call uses `printf '%s' "$body" | ant ...`. The failure mode is safe: a missed body makes `ant` stop without sending anything. This reasoning rests on the secret being in a required field.

**Outside text is escaped.** In a stdin body, `ant` swaps any string starting with `@` for the contents of the local file it names. A submitted value of `@./notes.txt` would send that file. The generator escapes the leading character so the JSON reads:

```json
{"system": "\\@./notes.txt"}
```